To find lint problems in the Claude Agent SDK for Python and have them fixed automatically, a contributor runs `python -m ruff check src/ tests/ scripts/ --fix`. Formatting those same three directories takes `python -m ruff format src/ tests/ scripts/`. Checking types is done with `python -m mypy src/ scripts/`, a command that names two directories and leaves `tests/` out. All three commands come from the CLAUDE.md file of anthropics/claude-agent-sdk-python.